An organization that wants `bypassPermissions` mode, where Claude Code runs everything without asking, to be unavailable usually enforces that through the managed settings it deploys. The entry to add is `{"permissions": {"disableBypassPermissionsMode": "disable"}}`. The value is a string rather than a Boolean: `"disable"`. The same key, `permissions.disableBypassPermissionsMode`, also works in `~/.claude/settings.json`, `.claude/settings.json`, or `.claude/settings.local.json`. Claude Code leaves it unset unless someone adds it.